A podcast-notes startup running on Claude Fable 5 wants a lower monthly bill and a model with more recent knowledge, but it cannot give up room for long transcripts.

Claude Fable 5.2, the current Fable model, meets both wishes. It costs $8 per million input tokens and $40 per million output tokens, against $10 and $50 for Claude Fable 5. One million tokens in and one million out therefore comes to $48 in place of $60 at base prices. Its reliable knowledge cutoff, the date through which a model's knowledge is most extensive and reliable, is June 2026, while Claude Fable 5's is January 2026.

The limits match. Both models have a 1M-token context window and 128K max output, and both use always-on adaptive thinking, where the model decides how much to think, with the effort parameter defaulting to `high` on the Claude API.